**Q: So I'm building a little tool that turns meeting notes into summaries with Claude, and I keep changing my mind about whether each prompt edit helped. What am I missing?**

Two pieces of groundwork, most likely. The first is a clear definition of the success criteria for your use case, which here means stating what a good summary is. The second is some way to test empirically against those criteria, so that you judge an edit by results. Anthropic's prompt engineering guide assumes both exist, along with a first draft prompt, before you begin improving anything. You have the draft, so spend your time on the other two. The page "Define success criteria and build evaluations" gives tips and guidance for that work.